**My Create Deployment response has an agent version I never sent**

*Quick one: in Anthropic's curl example the agent object has no version, yet the response shows one. Typo?*

It's not a typo. In the example for Create Deployment (`POST /v1/deployments`, Managed Agents beta of the Claude API), the request names the agent by ID and type only:

```json
"agent": {"id": "agent_011CZkYpogX7uDKUyvBTophP", "type": "agent"}
```

The 200 response then reports the agent with the version it resolved to:

```json
"agent": {"id": "agent_011CZkYpogX7uDKUyvBTophP", "type": "agent", "version": 1}
```

So the `version` field in the returned deployment tells you which version of the agent was deployed, which in that example is `1`. The agent you reference must exist and must not be archived.